# Questions about automating the workspace lifecycle on Claude Platform on AWS

**Is automation the only way to create a workspace?**
No. Claude Platform on AWS offers three places to create, update or archive a workspace: the Admin API, the AWS Console and the Claude Console. In the Claude Console you need the Admin role to do so.

**Which IAM actions does a CI/CD pipeline need for this job?**
Five, all in the `aws-external-anthropic` namespace: `CreateWorkspace`, `GetWorkspace`, `ListWorkspaces`, `UpdateWorkspace` and `ArchiveWorkspace`.

**What does the policy look like?**

```json
{
  "Version": "2012-10-17",
  "Statement": [
    {
      "Effect": "Allow",
      "Action": [
        "aws-external-anthropic:CreateWorkspace",
        "aws-external-anthropic:GetWorkspace",
        "aws-external-anthropic:ListWorkspaces",
        "aws-external-anthropic:UpdateWorkspace",
        "aws-external-anthropic:ArchiveWorkspace"
      ],
      "Resource": "*"
    }
  ]
}
```

**Can a role holding only this policy send messages to Claude?**
It cannot. The statement lists no inference actions, so neither `CreateInference` (`POST /v1/messages`) nor `CreateBatchInference` (`POST /v1/messages/batches`) is granted. The role manages workspaces without being able to call a model.

**Why is `Resource` a bare `*` when workspaces have ARNs?**
Two of the five actions, `CreateWorkspace` and `ListWorkspaces`, operate at the level of the account and not on an individual workspace. Putting a value such as `arn:aws:aws-external-anthropic:us-west-2:123456789012:workspace/wrkspc_01AbCdEf23GhIj` in `Resource` has no effect for them, so they have to be granted with `Resource: "*"`.

**My inference service account is limited to one workspace ARN but needs to enumerate workspaces. What should I add?**
Give it a separate `Allow` statement for `aws-external-anthropic:ListWorkspaces` with `Resource: "*"`. Adding the action to the statement that carries the workspace ARN would not grant it.